A Claude model with the higher sticker price, meaning the higher listed price per token, can turn out to be the cheaper option on the Claude API. The condition is that it finishes the same job in fewer turns than the lower-priced alternative would need. The outcome is possible but not automatic, since it depends on how the job actually goes. For this reason a comparison between models reads cost and output quality together and is expressed as cost per completed task.